A 1.1x multiplier on token prices is what Anthropic charges when a Claude workload needs to run in the US. It covers both kinds of tokens that are billed: the input tokens sent to the model and the output tokens the model generates. The name of this option on Anthropic's pricing page for Claude is US-only inference.